Having added runtime hints to a chess-coaching bot on `claude-opus-5-5`, a developer starts writing a cleanup job to delete those hints from the server once a game ends, and cannot find anything to delete.

No cleanup is needed. The hints are mid-conversation system messages, meaning `{"role": "system"}` entries appended to `messages` partway through a chat. They are a request-shape capability of the Messages API: part of how the request is laid out. They flow through the standard inference path, and nothing is stored server-side after the response.

The feature is also eligible for zero data retention (ZDR), with one qualification: restrictions apply to Covered Models. A developer noting its ZDR status should record that qualification along with the eligibility. For the chess bot, the cleanup job can be dropped.